Sometimes a tool points the client at extra context or data, such as a source file, by handing back a URI that the client can subscribe to or fetch. Version 2026-07-28 of the Model Context Protocol (MCP) permits this (a MAY) through a content item known as a resource link, marked `"type": "resource_link"`. Calling `resources/list` may not return that same resource, because links from tools are not guaranteed to be listed there.

```json
{
  "content": [
    {
      "type": "resource_link",
      "uri": "file:///project/src/main.rs",
      "name": "main.rs",
      "description": "Primary application entry point",
      "mimeType": "text/x-rust"
    }
  ]
}
```